Three requests reach Mei, who administers Claude for her university's teaching center. A seminar leader wants to share a body of work with co-instructors, a librarian wants Claude to do more than it does out of the box, and a journalism lecturer wants it to look things up online.

In Claude for Education, administrators choose which Education features to use and configure them in the account after getting started with the plan. Three features line up with Mei's requests:

- Project visibility and sharing
- Connectors, which extend Claude's capabilities
- Web search

Each has its own Claude Help Center article: "Project visibility and sharing", "Use connectors to extend Claude's capabilities", and "Enable and use web search". Mei decides which of them the university will use and then configures those in its account.